The target platform is established in Step 0 of the `/claude-api cost-optimize` workflow, as part of the scope. The code may target the first-party Anthropic API, Claude Platform on AWS, Claude Models on Google Cloud (Anthropic managed), Bedrock, Vertex, or Foundry. Feature availability varies across these platforms, so the answer filters which cost levers can be considered for the project at all.